200 MB is the largest file an admin can hand to Claude Tag when adding skills through organization settings as an uploaded archive instead of a synced GitHub repository. Size is one of three requirements. The file extension must be `.zip` or `.plugin`, and what the archive holds must be packaged the way Claude Code packages skills, in the format known as a Claude Code plugin. A 250 MB `.zip`, for example, is over the limit.